**My handler for the Claude API's key-enabling call only looks at the HTTP status, and two different failures both come back as 400. How do I tell them apart?**

Read `error.details.error_code` in the response body. The Enable API Key endpoint, `POST /v1/organizations/api_keys/{api_key_id}/enable`, puts its endpoint-specific error codes in that field, and each status is shared by two codes. HTTP 400 goes with `org_api_key_limit_exceeded` and `workspace_api_key_limit_exceeded`, while HTTP 403 goes with `api_key_requester_unconfirmed` and `sandbox_egress_restricted`.

Those four aren't the only possible failures. Like any method in the Claude API, this endpoint can also return the general HTTP errors, so keep a fallback branch for responses that match none of the four codes.